**Q: My bar chart shows market share by region, but the growth rates are buried in the legend. I know it's not working, and I don't know which chart type would be better. Can Claude help?**

You don't need to name a chart type. Tell Claude for PowerPoint what is wrong and what the audience should see. For a chart like yours, this request worked: "This chart is trying to show two things at once, market share and growth rate. Replace it with a visualization that makes both dimensions clear. I want the audience to immediately see which regions are large today versus which are growing fastest." Claude replaced the bar chart with a clustered horizontal bar chart with proportionally scaled bars, showing both dimensions without legend text. The replacement was native and editable in PowerPoint.